**Why files vanished halfway through a long analysis**

Files that Claude wrote early in a lengthy code execution turn disappear if the continuation request lands in a fresh sandbox. In the Claude API, this happens when an application resumes a paused turn but omits the ID from the response's `container` object. Two things belong in the continuation: the paused response, unmodified, and that ID as the `container` request parameter (in the Python SDK, `container=response.container.id`, where `response` is the paused response). The stop reason that calls for this handling is `pause_turn`.